A number, a title and a source line are the three things that no chart or table in an initiation report may lack. The numbering runs in one sequence (Figure 1, Figure 2, Figure 3 and so on) across the whole report, the title must be descriptive, and the source line always goes at the bottom. These rules come from the Equity Research Initiation Report Template, part of the initiating-coverage skill in Anthropic's anthropics/financial-services GitHub repository.